**Test users only** is a value of **Who can link** on an OAuth app's **Settings** tab in the Claude Console. If your app shows it, do three things before deploying changes for sign-up from your connector (signing in with Claude beta). Add the test account's email address to the **Test users** list. Display the Claude sign-in button only to test users, for example by checking a cookie. Confirm that your login page recognizes the browser as a tester's. An unrestricted button appears to every visitor and fails for them.